What Claude may connect to, which features staff can use, and the instructions shaping Claude's interactions with users can all be given default settings for a department's sub-agencies. Anthropic's name for the mechanism that establishes these defaults is layered configuration, and the company announced it on July 7, 2026 as part of Claude for Government.